**What's the scope of a memory store in Claude Managed Agents? Is it tied to one session?**

No, it belongs to the workspace. A memory store is persistent memory in Claude Managed Agents (beta) that survives across sessions, which lets an agent keep information from one session and use it in the next. Think of a support agent that records a customer's preferred setup on Monday and finds it again in Thursday's session.

The store holds memories, which are text documents of up to 100KB each. You connect it to a session through the `resources[]` array when you create that session. The store's own endpoints live under `/v1/memory_stores` and use the beta header `agent-memory-2026-07-22`, which the SDK sets for `client.beta.memory_stores.*` calls.